Claude's file creation feature was set up in four steps, according to Anthropic's September 9, 2025 post:

1. Enable "Upgraded file creation and analysis" under Settings > Features > Experimental.
2. Upload relevant files or describe what is needed.
3. Guide Claude through the work via chat.
4. Download the completed files or save them directly to Google Drive.